A pod with no route to `downloads.claude.ai` produces one failing line when you diagnose Claude Code's self-hosted Agent Proxy in Kubernetes, and that result is anticipated. The line is the update-host line. It appears in the output of `claude self-hosted-agent-proxy doctor`, which on Kubernetes has to be run from within the container that holds the proxy.